Claude continues the same response after a tool result arrives, so it needs the reasoning that led to the call. For that reason, an application on the Claude API returns the assistant message whole, and the next request of the turn has that reasoning in its context on every Claude model. The carriers are the `thinking` and `redacted_thinking` blocks from the turn's earlier requests. If code drops all of them, Claude loses that reasoning, even when no error appears.